**How long should my job wait on a plugin content scan?**

*I'm new to the Plugins API on Claude Platform. What timeout am I supposed to use while the status says `processing`, and what happens when I hit it?*

You pick the time limit yourself; 15 minutes is one example. A version whose content scan is still `processing` when your limit runs out is handled like a blocked version, unless you know that scanning is off.

Hitting the limit is not a cue to upload the same files again, so leave that out of your timeout handler. Check the scan again later instead. If you have reached your limit several times and the scan still reads `processing`, contact support.